# Reviewing a pull request that starts a Claude Managed Agents session with a file

The change below, written with the Python SDK for Claude Managed Agents (beta, header `managed-agents-2026-04-01`), hands a spreadsheet export to an agent through the Files API. The `client`, `agent` and `environment` objects exist already.

```python
file = client.files.upload(file=Path("tmp1.csv"))

session = client.beta.sessions.create(
    agent=agent.id,
    environment_id=environment.id,
    resources=[
        {"type": "file", "file_id": file.id, "mount_path": "/sales.csv"},
    ],
)

instructions = "Summarize the file at /sales.csv"
```

**Upload: approved.** The order is right. `client.files.upload` runs first, and the `file.id` that it returns is the ID the session needs for mounting.

**Mount: approved.** An uploaded file enters the session's sandbox when it is listed in the `resources` array of `client.beta.sessions.create`. The entry has the expected `type` of `"file"` and passes the ID as `file_id`.

**Path in `instructions`: change requested.** A `mount_path` is not the final location. It is rooted under the session's uploads directory, so `/data.csv` would be read at `/mnt/session/uploads/data.csv`. By the same rule, this file lands at `/mnt/session/uploads/sales.csv`, and the instruction should name that path.

**File name: change requested.** `tmp1.csv` says nothing about its contents. Setting `mount_path` is optional, but the uploaded file should carry a descriptive name so that the agent can identify it. Rename it before uploading.

```python
file = client.files.upload(file=Path("sales.csv"))
instructions = "Summarize the file at /mnt/session/uploads/sales.csv"
```

**Note for ports to other SDKs.** The field is spelled `mountPath` in Java and PHP and `MountPath` in C# and Go.